SEP-1708, titled MCP Client-Brokered Filesystem Access, was a Model Context Protocol proposal for a `files/*` method family that would stand beside Resources. It closed on 23 January 2026. The MCP Filesystems Working Group charter lists a parallel `files/*` primitive as out of scope. The group instead broadens the existing Resources primitive, which addresses content by URI, so that it carries filesystem semantics.